**`/effort auto` in Claude Code**

`/effort auto` clears the effort level saved in `modelSettings` for the model you're currently using. `modelSettings` is the settings key that holds a level per model. The command leaves the other models' entries as they are, and any top-level `effortLevel` also stays in place. To change or remove a level saved for a different model, edit that model's entry.

```text
/effort auto
```